To check whether a vault credential has been archived, a configuration using the Anthropic Terraform provider can read a value that is null while the credential is not archived and otherwise gives the time of archiving. That value is `archived_at` on `anthropic_beta_vault_credential`. The resource exposes three more read-only strings: `id`, the unique credential ID beginning with `vcrd_`, and the RFC 3339 timestamps `created_at` and `updated_at`.